**`disableAutoUpdates`**

`disableAutoUpdates` controls auto-updates in Claude Desktop on third-party (3P). When this managed-configuration key is `true`, the app stops sending requests to Anthropic's update feed and stops downloading new builds. Linux needs a second step, because `apt` updates are turned off on the device and not through the key: administrators must also keep Anthropic's apt repository off the machine.